**My acceptance rate came out as 900%**

*I divided `accepted` by `rejected` for the edit tool in Claude Code Analytics API data: 45 over 5. That's clearly off. What's the right formula?*

The denominator is the total number of proposals. Tool acceptance rate is `accepted / (accepted + rejected)`, so 45 accepted and 5 rejected Edit tool proposals give 45 / 50, or 90 percent. Compute it separately for each tool type under `tool_actions`: `edit_tool`, `multi_edit_tool`, `write_tool`, and `notebook_edit_tool`. In Python, for one record:

```python
for tool, c in record["tool_actions"].items():
    total = c["accepted"] + c["rejected"]
    if total:
        print(tool, c["accepted"] / total)
```

The `if total` check avoids dividing by zero when a tool had no proposals.